**Q: Where did the built-in Claude Code skills and our org's plugin marketplace go? We have the HIPAA configuration on.**

They depend on a setting named **Skills**, which an Owner turns on in **Organization settings > Plugins & skills**, in the "Policy" tab. In a Claude Enterprise organization with the HIPAA configuration applied to Claude Code and Cowork on members' own computers (local mode), these stay off until then:

- Skills that ship with Claude Code
- Skills in a member's Claude account, uploaded by the member or provided by the organization
- The organization plugin marketplace
- Claude's suggestions of skills and plugins

The Business Associate Agreement (BAA) covers none of them, so protected health information must stay out of them after Skills is on. Claude's suggestions of connectors to add are different: they are not available at all.